"Build an agent that thinks across tool calls" also reaches across turns. In this Anthropic example for Claude Platform, the inventory agent retains its reasoning after a turn ends and has it in the next one. The related rule on the Claude API concerns thinking blocks, the response blocks that contain a summary of Claude's thinking. Sending them back is mandatory inside a tool loop and recommended in other turns, since the models that keep earlier blocks make use of that reasoning.